**Writing a runbook: default retry behavior of the Rust client for Claude?**

*On-call folks need the exact list and any exceptions.*

Out of the box, the Anthropic Rust SDK (beta) retries up to two times, making three attempts in all. The retried failures are:

- connection errors
- timeouts
- 408 Request Timeout
- 409 Conflict
- 429 Too Many Requests
- 5xx server errors

One exception belongs in the runbook. Some create methods, `client.messages().batches().create()` among them, are retried only after a 429 or when the SDK can't connect. That narrower rule exists to avoid duplicate resources. An `x-should-retry` response header, when present, is also followed instead of the status, and `max_retries()` changes the count.